A stream that has begun keeps running in the Anthropic TypeScript SDK even after the per-attempt time limit has elapsed. For streaming requests and file downloads, that limit stops mattering once the response headers arrive. Non-streaming calls are bounded much more fully: their headers come only with the finished response, which puts Claude's entire response time inside the limit, and reading the body counts too. The setting with this two-sided scope is the `timeout` option.